Continuing an old claude.ai conversation after it has been imported into Claude Desktop on a third-party provider (Claude Desktop on 3P) changes who answers: the organization's configured provider generates the reply, and claude.ai doesn't. The first time you send a message in such a chat, the app asks you to confirm. You give that confirmation by clicking "Trust and resume."